`e.isReadOnly` is a property on the `tool.check` event that a Claude Code mod receives about a tool call. It is set when that tool call is read-only. Claude Code 2.1.304, released on October 19, 2026, added the property, which gives a mod's `tool.check` hook a direct way to see whether the call it is checking only reads.

```
e.isReadOnly
```